**Q: My team keeps most of our Claude chats inside projects. What happens to those chats when the project itself goes away? We use Chat and Cowork unified on Enterprise.**

They go with it. In the new unified Claude experience, which Enterprise admin settings show as Chat and Cowork unified, conversations in a project are deleted together with the project.

That happens in one of two ways. A user can delete the project, or the project can reach the end of its retention period under your organization's custom data retention setting. For the second case, the project and all of its conversations must have been inactive for the project's retention period.